Uncertainty about model choice has a default resolution on Claude Platform. A developer who cannot yet tell which Claude model suits a project is pointed, for most workloads, to the one designed for knowledge work and for agentic coding that runs a long time, including multihour autonomous coding agents. That model is Claude Opus 5.6, and its Claude API model ID is `claude-opus-5-6`.